A practice manager is training new staff to read estate meeting documents and wants to tell them exactly where each kind of information sits, so they don't have to hunt for it.

When the document comes from the estate-and-tax-brief skill in Anthropic's Claude for Financial Advisors plugin, the layout is fixed. The skill prescribes six parts in this order:

1. Executive Summary
2. Since We Last Met
3. Document status
4. Prior-year tax look-back
5. Comparison table
6. Flags, sorted by priority

The summary leads, sitting above the analysis it summarizes. The recap of earlier discussions follows so that the meeting doesn't retread old ground. The comparison table sets each account's actual titling and beneficiary against the plan's intent, and the flags, the mismatches that need the advisor's attention, come last. Her staff can expect this sequence for any household.